A test suite for medical billing software needs realistic claims, and a developer considers opening last month's export in Claude Code, which the company runs through Microsoft Foundry. The export holds patient names and procedures, which are protected health information (PHI). The company's Azure subscription already has the HIPAA configuration enabled, so the step seems safe.

It isn't. HIPAA readiness, Anthropic's arrangement for organizations that handle PHI, does not cover Claude Code through Microsoft Foundry. Having a Business Associate Agreement (BAA) with Anthropic, the HIPAA configuration and, for deployments hosted on Azure, a BAA with Microsoft doesn't change that exclusion.

PHI has to stay out of those Claude Code sessions, so the developer leaves the export closed and builds the test claims from invented patients. Other exclusions exist too, listed under "What HIPAA readiness does not cover".